The `uri` field of a Model Context Protocol (MCP) `Root` identifies a directory or file that the server can operate on. In protocol version 2026-07-28, where roots are deprecated, the value must start with `file://`, as in `file:///home/user/projects/myproject`. Future versions of the protocol may relax this restriction to allow other URI schemes.